**Length and character rules for naming a custom tool**

Between 1 and 128 characters, drawn from letters, digits, underscores and hyphens: that is the rule for what a custom tool may be called on a Managed Agents agent on Amazon Bedrock. The value also has to be unique. In the Anthropic Terraform provider, the string goes in `tools.custom.name` on the `anthropic_beta_bedrock_agent` resource.

```terraform
tools = [{ custom = { name = "get_weather" } }]
```